A curl script that sends a single request to a Claude Admin API list endpoint receives a single page, which may not be the whole list. The auto-paging that the SDKs offer is not part of a raw HTTP call, so the script makes more requests to continue. The mechanism for that is cursor pagination. The organization member list is one endpoint that works this way:

```http
GET /v1/organizations/users?limit=10
```